The ad-manager skill in Anthropic's Small Business plugin forbids Claude from inventing a price, guarantee, discount or credential in an ad. The test is whether the business owner has said it: if not, it stays out of the ad. The skill describes the rule in these words: "This is a legal exposure, not a style preference."